**Can I customize Google authentication in Anthropic's TypeScript Vertex client?**

We handle Google credentials in our own way, and I'd like more control over how the client authenticates. Has the SDK ever supported that?

**Answer:** Yes, and support came in two steps. Version 0.3.0 of the Anthropic TypeScript Vertex SDK, released on 2024-03-19, added support for overriding Google auth. Version 0.12.0, released on 2025-07-03, added support for the `AuthClient` interface to make authentication more flexible. If you want to work with `AuthClient`, 0.12.0 is the minimum version. A related change came in version 0.19.0 (2026-06-30), which bumped `google-auth-library` to `^10.2.0`.